**AI Fluency for Scientists: an overview of the course**

AI Fluency for Scientists is a beta course on Claude Academy, found at academy.claude.com/courses/ai-fluency-for-scientists. It is a structured program that teaches scientists how to approach their work in an AI-fluent way. The intended learners are working scientists in the life sciences, whether their work is at the bench, computational or clinical, and no experience with AI is needed to start.

The course consists of 40 lessons and runs about 3 hours in total. It does not award a completion badge.

Three abilities are the stated outcomes. A learner who finishes should be able to get help analyzing sensitive data without sharing that data. The learner should also be able to ask for answers that can be checked, meaning that the code, assumptions and sources are shown. The third ability is handing off a whole workflow and testing whether the result can be trusted.

The lessons are grouped into six parts, in this order:

1. Lay the groundwork
2. Give AI the context and goals it needs
3. Build good habits for working with AI
4. Learn to work agentically
5. Find the edge of Claude's evolving capabilities
6. Set benchmarks for the progress that matters to you

The sequence opens with planning how to collaborate with an AI and closes with measuring whether new models improve at the learner's own tasks. The third part teaches seven habits that apply to any task and any AI tool, while the thinking and the decisions stay with the scientist.